A hobbyist points a Claude browsing sample at his own test site, where one button pops up a message box, and every later step stalls and fails. The example driver of the Browser Toolset Quickstart (anthropics/claude-quickstarts) does not handle a page that stops answering, including one that opens an alert, confirm or prompt dialog. Every later call, `navigate` included, fails after 60 seconds.

The quickstart's README lists two related gaps. If a page replaces itself by script before its document is parsed, `navigate` waits for a document that never arrives and gives up after 30 seconds. If a click or a page script starts a navigation, the next read can fail once or read the old page, and the model reads again or waits. These cases belong to the list of omissions, most of which a production driver needs to cover.